Blocking 95% of jailbreak attempts in testing, while raising over-refusal rates only minimally, is the result that Anthropic's Zero Trust for AI Agents guide claims for Anthropic's approach to one prompt injection defense. That defense places AI-based systems over an agent's prompts and responses to look for signs of manipulation, serving as an additional layer of detection. These systems are called constitutional classifiers.